**Q: Once my wallets are in and the on-chain data is pulled, what does the middle of the TRES onboarding roadmap cover?**

Steps 3 to 5 of the roadmap in the TRES Finance plugin's tres-onboarding skill deal with balances and cost basis. Step 3, Validate Balances, cross-checks the balances in TRES against on-chain sources. Step 4, Reconciliation, is where you review and resolve any balance gaps. Step 5, Cost Basis, configures and runs the cost basis calculation. These three come after wallet upload and data collection, and before the steps that handle unidentified addresses, contacts and rollup rules.